**Our company runs two identity providers. Does Claude's centralized management handle that, and do we need Claude Enterprise for it?**

It handles that, and Claude Enterprise isn't strictly required. Support for more than one identity provider per company is now generally available in centralized management, according to Anthropic's Claude changelog. It covers two kinds of parent organization, the level that sits above a company's organizations and manages settings such as single sign-on. The first is a parent that has a Claude Enterprise organization. The second is a parent that has only Claude Console organizations. A company in either situation can use more than one identity provider.